`COMPOSE_PROJECT_NAME` must be exported in your upgrade terminal if a Docker Compose stack of self-hosted Claude Managed Agents has a custom project name. Its companion, `COMPOSE_FILE`, applies when the stack uses extra Compose files. That variable has to list every file, which includes `docker-compose.yml` and any `docker-compose.override.yml`. For example:

```bash
export COMPOSE_FILE=docker-compose.yml:docker-compose.egress.yml
```